Nightly snapshots of a development VM go to shared storage, and Rahul, who administers it, worries that a stray snapshot could expose the tokens that a developer's server-testing tool keeps on disk.

Supplying a key to the MCP Inspector (v2) targets this case. With a key, the Inspector encrypts its secrets file with AES-256-GCM, and it stretches the key with scrypt against a random salt generated for each write. A file that leaks on its own, as a backup, snapshot, copy or commit, is then protected, provided the key is high-entropy and did not leak with it.

Encryption does not stop anyone who can read the key where it lives, or code running as the same user. Root on the host and the `docker` group are not stopped either: they can read the file, the key, or the process memory holding decrypted values. Rahul must keep the key out of the snapshots.